Five workspaces serve the clients of an event-ticketing chatbot, with eligible and ineligible venues mixed in each. The developer expects that signing the no-retention agreement changes nothing until someone enables it workspace by workspace. The company has Legacy ZDR, so that expectation is wrong.

With Legacy ZDR, accepting the end-customer zero data retention (ZDR) terms in Anthropic's Verification Portal itself turns on access with ZDR to the models that the terms cover. That access reaches every workspace without 30-day retention in the organizations that serve end customers. Any of the five workspaces lacking 30-day retention would be included, ineligible venues and all. The developer should review how to separate eligible traffic before an admin accepts.

A similar effect exists on Claude Models on Google Cloud (Google managed), where accepting can also give ZDR to a whole linked Google Cloud project.